**What text goes in the failed result when I stop an async tool call early?**

*I'm new to async tools on the Claude Messages API. When I cut a slow call short, is "error" enough as the message?*

Give Claude three parts in the `content`, in order. Open with whatever identifies the work, such as the job ID. Follow with any output you collected but haven't sent yet. Close with the sentences `This tool call was stopped before it finished. Its outcome is unknown.`

For a test job that was previously answered with a `"running"` result, the block looks like this:

```json
{
  "type": "tool_result",
  "tool_use_id": "toolu_01",
  "content": "Job 12: FAILED test_login. This tool call was stopped before it finished. Its outcome is unknown.",
  "status": "failed"
}
```

Use this when your application can no longer send the call's real outcome.